**Q: I backgrounded a conversation called `my-session` and now I see `my-session (2)`. Did it overwrite or rename my older one?**

Neither happened. When you send a Claude Code conversation to the background and a different background session on the list already has that name, Claude Code numbers the new row's name. The existing row's name is left alone, so `my-session` is still your older session and `my-session (2)` is the conversation you just backgrounded.

To give the new one a clearer label, open agent view with `claude agents`, select its row, and press `Ctrl+R` to rename it. Agent view is in research preview, so its keyboard shortcuts may change.